**Does ordering matter between waiting, starting new jobs and saving Claude's reply? I do them however.**

It matters. When a response contains calls, Anthropic's Python loop for async tools on the Messages API (slow calls get a `running` result now and a final one later) works in this sequence:

1. Hold a `wait` call, or just collect the calls that have already finished.
2. Start the new calls and build their first results.
3. Append Claude's response to `messages`.
4. Append one `user` message with all the results.

A hold is the time your application leaves Claude's `wait` call unanswered, up to 600 seconds in that loop. Because the response is stored only after the hold, an error during it can't leave `messages` containing a call that has no answer.